**To total a Claude Messages call's output from OpenTelemetry, I add `gen_ai.usage.reasoning.output_tokens` to `gen_ai.usage.output_tokens`, right?**

No, that counts the thinking twice. On the `anthropic.messages.create` span from the Anthropic SDK or the Claude API, `gen_ai.usage.reasoning.output_tokens` is an integer count of thinking tokens, and those tokens already belong to the output tokens in `gen_ai.usage.output_tokens`. Treat it as a breakdown of the output figure.

Expect gaps as well. The attribute is absent when thinking tokens aren't counted apart from the other output tokens, for example on a model whose responses don't include details for the output tokens. A missing value therefore doesn't establish that no thinking happened.